Freelance translator Hana bills by the hour and records her hours against ClickUp tasks. Some days she forgets to start the clock, and on others she cannot remember whether it is still running. She wants to know if connecting Claude would reach that part of ClickUp.

The ClickUp connector for Claude offers five time-tracking tools:

- `clickup_start_time_tracking`
- `clickup_stop_time_tracking`
- `clickup_get_current_time_entry`
- `clickup_add_time_entry`
- `clickup_get_task_time_entries`

The first two start and stop tracking. When she is unsure what is being tracked right now, `clickup_get_current_time_entry` is the tool for the current entry. For a session she forgot to record, `clickup_add_time_entry` adds an entry. At invoicing time, `clickup_get_task_time_entries` retrieves the time entries for a task. These five are part of the 24 tools on ClickUp's Claude marketplace listing.